An authorization server that supports Client ID Metadata Documents for the Model Context Protocol (MCP), version 2026-07-28, has three mandatory validations. It MUST validate that the `client_id` in the fetched document matches the URL exactly. It MUST validate redirect URIs presented in an authorization request against those listed in the metadata document. It MUST validate that the document is valid JSON and contains the required fields, which are at least `client_id`, `client_name` and `redirect_uris`.